**I always thought the HTTP status code alone decides whether the Anthropic Java SDK retries. Is that right?**

Not entirely. The status matters, but a Claude API response can include an `x-should-retry` header with the value `true` or `false`, and when it does, the Anthropic Java SDK follows the header instead of the status. For example, 5xx server errors are normally retried, but a 5xx response with `x-should-retry: false` is not. A value of `true` works in the other direction and tells the SDK to retry. Without the header, the usual list applies: 408, 409, 429 and 5xx responses, along with connection errors and timeouts.